A name, a description and a path in the sandbox are what an agent sees for each skill found in a GitHub repository mounted on its cloud session through `github_repository`. In Claude Managed Agents (beta), the fuller material is read when a task matches. If a repository ships a migration skill with a helper script and the task is a migration, the agent reads both the script and the skill's main file. That file is `SKILL.md`, written in the format that uploaded custom skills use.